**Q: We're on Claude Enterprise and we limit which desktop extensions staff can use. How do I approve the 10x Genomics one?**

With the Desktop Extension Allowlist in use on a Team or Enterprise plan, an Organization Owner does this:

1. Go to Admin settings > Connectors.
2. Click the "Desktop" tab at the top.
3. Confirm "Allowlist" is toggled on.
4. Click "Browse".
5. Type "10x Genomics" in the search field.
6. Click 10x Genomics.
7. Click "Add to your team".

Then tell your team to download the Claude Desktop App and install the extension themselves from Settings > Extensions, authenticating with a 10x Cloud Analysis account.